**Per-developer AWS sessions on the Claude apps gateway: user ID instead of email? And what if a token has no email?**

Set `session_name: sub` in the upstream's `assume_role` block, and the gateway names each developer's assumed-role session by user ID rather than email.

```yaml
upstreams:
  - provider: bedrock
    region: us-east-1
    auth: {}
    assume_role:
      role_arn: arn:aws:iam::123456789012:role/claude-gateway-bedrock-user
      session_name: sub
```

When a developer's token lacks the claim that `session_name` names, the gateway doesn't send that developer's requests through this upstream. The operator log then says to switch to `sub` or to set `oidc.email_claim`, a setting in the identity provider section of `gateway.yaml`. On Amazon Bedrock upstreams, this feature needs a gateway running Claude Code v2.1.281 or later.